**I'm sketching the request flow for an agent that uses Claude's memory tool. After my first API call, who does what?**

Your first request declares the memory tool, and Claude's reply closes with a `tool_use` block. That block only asks for an operation; nothing has been read or written yet. A request to list the memory directory looks like this:

```json
{
  "type": "tool_use",
  "id": "toolu_01C4D5E6F7G8H9I0J1K2L3M4",
  "name": "memory",
  "input": {"command": "view", "path": "/memories"}
}
```

Your application then executes the operation against its own storage, puts the outcome in a `tool_result` block, and sends the conversation back so that Claude can carry on. This is the standard tool-use loop of the Claude API, with memory operations as the tool calls.